**Review comments on a project plan: Claude features for a legal research publisher**

The plan under review proposes two features, case digests for subscribers and a help chat on the account page. My comments follow in order.

**On "Digests: approach to be invented in-house."** Read the existing guidance first. The Claude Platform documentation has a legal summarization guide, which shows how to summarize legal documents with Claude in order to pull out key information and speed up research. That matches what the digests are for.

**On "Help chat: reuse the digest approach."** These are separate use cases with separate guides. For the chat, use the customer support agent guide. Its subject is building intelligent, context-aware chatbots with Claude that improve customer support interactions.

**On "We'll use the Messages API, so the agent loop is provided."** This is incorrect. The agent loop is the cycle of calling Claude, running the tools it requests and returning their results. On the Messages API, we write that loop, and we run our own tools and infrastructure. The benefit is control, more than either the Claude Agent SDK or Claude Managed Agents gives. If we want that control, the estimate needs a line for building the loop.

**On "Alternative: Claude Agent SDK, nothing for us to operate."** This overstates it. The Claude Agent SDK does provide the agent loop and tool execution, but they run inside a process that we operate. It falls between the Messages API and Claude Managed Agents, so the plan should name who keeps that process running.

Please revise the estimate for both options and resubmit.